Before a Google Tag Manager change goes live, a workspace or version can be compared with the live version to see what it adds, removes or changes. PaidSync's Claude marketplace plugin, Google Tag Manager Skills by PaidSync.ai, has a skill for that comparison, which also addresses the risk of each item, a preview test and a planned rollback. Its name is gtm-publish-review.